# Code review: an animated game board in a Claude Code mod

This JavaScript mod draws a board in a Claude Code pane opened with the `id` `board`. The first draft returned one `Box` per square from the `ui.render` hook, which is the hook that tells Claude Code what to draw.

**Comment 1: replace the boxes with one `Raster`.** Game boards, heat maps, and sparklines in the terminal are what `Raster`, a grid of colored cells, is for. Only the terminal has it, so test `e.surface !== 'terminal'` and return `Text` in other apps.

**Comment 2: pack the cells with a helper.** `Raster` expects `cells` as a base64 string. Keep the board as rows of `[character, color]` pairs and convert them:

```javascript
const DEFAULT_COLOR = 0x01000000

function cellsOf(rows) {
  const numbers = rows.flat().flatMap(([char, color]) => [char.codePointAt(0), color, DEFAULT_COLOR])
  return new Uint8Array(Uint32Array.from(numbers).buffer).toBase64()
}

// Inside the hook, with Raster from $.ui.resolve(e)
Raster({ key: 'grid', columns: 3, rows: 2, cells: cellsOf(rows) })
```

**Comment 3: the background constant was wrong.** The second draft passed `0x000000` to mean "no background." That number is inside the 24-bit RGB range, so it's an ordinary color, just as `0xc62828` is a red. The terminal's default is `0x01000000`, one past the top of the range.

**Comment 4: animate with `$.ui.blit`.** Once the grid is on screen, a move needs a repaint of only that element:

```javascript
$.ui.blit({ requestId: 'board', key: 'grid', columns: 3, rows: 2, cells: cellsOf(newRows) })
```

Pass the pane's `id` as `requestId`, reuse the `Raster`'s `key`, and keep the size the same. The `ui.render` hook doesn't run again for this repaint. Check as well that every game piece is a character one cell wide.